The Claude Mobile app is the wrong starting point for linking health records to Claude, because the first-time connector setup can't be finished there. A Pro, Max, or Ultra user in the United States should instead start from Claude.ai or the Claude Desktop App. Under Settings > Connectors, the entry to look for is "HealthEx". After clicking "Connect", the user decides whether Claude may access the service, then verifies their identity with CLEAR and gives revocable consent as HealthEx directs, all before any records are retrieved.